Keiko is an engineering lead who writes team progress notes, occasional all-hands bulletins, answers to recurring staff questions, and now and then a memo that fits none of those. She wants to know which set of writing rules Claude would use for each.

The internal-comms skill in Anthropic's GitHub repository anthropics/skills keeps four guideline files in its `examples/` directory. `examples/3p-updates.md` is for Progress/Plans/Problems team updates. `examples/company-newsletter.md` is for company-wide newsletters. `examples/faq-answers.md` is for answering frequently asked questions. `examples/general-comms.md` is for anything else that doesn't explicitly match one of the other three. Keiko's team notes, if they follow the Progress/Plans/Problems form, go to the first file, her bulletins to the second, her answers to common questions to the third, and her odd memo to the general file.